When a colleague shares a plugin with you in Claude, or your organization supplies one, you don't have to hunt through the browsable list to find it. Both kinds appear in a section placed above the plugins you can browse on the Plugins page, and that section is named Your plugins. Team accounts see this layout as the rollout starting November 30, 2026 reaches them, Enterprise accounts in the following weeks, and Free, Pro, Max, and Ultra accounts already.